**We allowlisted `{ "source": "github", "repo": "acme-corp/*" }` in Claude Code, and I figured the star covered every branch and tag too. A teammate's marketplace pinned to `v2.0` got rejected, though. What's going on?**

The star is an owner wildcard (Claude Code v2.1.223 or later), and it covers repository names, not refs. A `ref` is a branch, tag, or commit SHA. In `strictKnownMarketplaces`, wildcard entries handle `ref` the way exact entries do: with no `ref`, the entry matches only sources that specify none, and with a `ref`, it matches only sources carrying that exact value. To allow the pinned source, add a second entry:

```json
{ "source": "github", "repo": "acme-corp/*", "ref": "v2.0" }
```

`blockedMarketplaces` behaves differently. There, a wildcard entry that omits `ref` blocks all refs of the repositories it matches.